**Exclusion check outcomes in Anthropic Sandbox Runtime on Windows**

The exclusion check in Anthropic Sandbox Runtime (srt) on Windows (alpha) compares each path a session would grant with the exclusions recorded with the user-profile read grant. The outcome depends on where the path sits and on the kind of exclusion:

| The path is … | a protected path | the temporary directory |
| --- | --- | --- |
| the excluded path itself | refused | refused |
| inside it | refused | allowed |
| above it | refused | refused |

A path above an exclusion counts because a grant inherits. An excluded store created again beneath that path would carry the grant.